**Two migrations, one week apart: a developer's log**

*Monday.* Our repository-analysis tool sends very large prompts to Claude Sonnet 4.5 with the `context-1m-2025-08-07` beta header. That header stopped having any effect on Claude Sonnet 4.5 and Claude Sonnet 4 on April 30, 2026, when the 1M token context window beta was retired for them, and anything over the standard 200k tokens has errored since.

*Tuesday.* The retirement notice named two destinations, Claude Sonnet 4.6 and Claude Opus 4.6, where the 1M window was included at standard pricing with no beta header required. I picked Claude Opus 4.6 and deleted the header.

*The next Monday.* A teammate proposed moving our separate refactoring agent from Claude Opus 4.6 to Claude Opus 4.7. At its launch on April 16, 2026, Anthropic called Claude Opus 4.7 its most capable model for complex reasoning and agentic coding, and the price matched Claude Opus 4.6 at $5 / $25 USD per MTok (million tokens). Matching prices don't make this a one-line edit. Claude Opus 4.7 shipped with an updated tokenizer and with API breaking changes versus Opus 4.6, so I am reading the migration guides first and re-measuring token counts.

*Wednesday.* I am making the changes in Claude Code, which came bundled with the Claude API skill. Anthropic released that open-source Agent Skill on April 29, 2026 to give Claude up-to-date reference material for building on the Messages API and Claude Managed Agents, across eight languages. A copy lives in the Anthropic skills repository at https://github.com/anthropics/skills/tree/main/skills/claude-api.